Two requests landed on Hana's desk at the genomics core facility in the same week. One lab wants to know which stretches of DNA are open in each of its cells. Another treated cells with a compound and wants to study what differs from the untreated controls.

Hana can handle both with the scVI-Tools skill bundle, a single skill that gives Claude access to deep learning-based single-cell analysis with scvi-tools. The first request is chromatin accessibility analysis, which the bundle covers with PeakVI and scBasset. The second is perturbation analysis, which it covers with contrastiveVI. After downloading the scvi-tools skill ZIP file and installing it in Claude Code or Claude.ai, she asks Claude for a PeakVI or scBasset workflow for the first lab and a contrastiveVI workflow for the second.